**Q: The quotes I'm showing from PDF citations look ragged, with odd line breaks and a strange character in the middle of words. Am I encoding the file wrong?**

These are likely extraction artifacts. The `cited_text` of a Claude API PDF citation, which holds the supporting passage, can contain `\r\n` line breaks and `\u0002` characters where words were hyphenated, as in "self\u0002improvement" or "prefer\u0002ences". Clean it before display. The Claude Cookbook's Python helper normalizes the whitespace:

```python
cited_text = citation.cited_text.replace("\n", " ").replace("\r", " ")
cited_text = " ".join(cited_text.split())
```

Those lines leave `\u0002` in place, so handle it separately. Deleting it with `cited_text.replace("\u0002", "")` gives "preferences" correctly but produces "selfimprovement", where the hyphen belonged to the word.